Reviewing a pull request, a cloud administrator notices that a colleague took an ARN from the agent list and labelled it as the agent's IAM role. He wants to check what that value really points to and whether every agent has one.

In the items returned by the `anthropic_beta_bedrock_agents` data source of the Anthropic Terraform provider (public beta), `resource_arn` is the ARN of the agent itself, not of an IAM role, so the label is wrong. The value never changes. It is null for an agent that was created without one, which means that code collecting these values should allow for nulls:

```hcl
data "anthropic_beta_bedrock_agents" "agents" {}

output "agent_arns" {
  value = [
    for a in data.anthropic_beta_bedrock_agents.agents.items :
    a.resource_arn if a.resource_arn != null
  ]
}
```

This output lists the ARNs and skips agents that have none.